After an update, a platform engineer named Tomasz notices that one of his locked-down automation jobs can still talk to its own helpers but no longer reaches a separate Claude session that he uses for coordination. He launches that job with Claude Code's `--restricted` flag.

The cause is a change in Claude Code 2.1.359 (January 5, 2027). That release changed `--restricted` sessions so that they message only their own subagents and teammates. An exception was made for cloud sessions, which this limit does not cover.

Tomasz does not have to drop `--restricted` to get the wider messaging back. Naming the SendMessage tool in the `--tools` flag allows more, so he adds SendMessage to the tools that he lists for this one job. His other restricted jobs leave SendMessage unnamed and keep messaging only their own subagents and teammates.